**Q: In the Zoom plugin's Windows recording example, once my app is made co-host mid-meeting, it skips the permission check and just starts recording, right?**

It doesn't skip the check. The Windows local recording example in the partner-built Zoom plugin (anthropics/knowledge-work-plugins) handles role changes with two functions, one for becoming host and one for becoming co-host:

```cpp
void onIsHost() {
    std::cout << "Now host - can start recording" << std::endl;
    attemptToStartRecording();
}

void onIsCoHost() {
    std::cout << "Now co-host - checking recording permission" << std::endl;
    attemptToStartRecording();
}
```

Both call `attemptToStartRecording()`, and that function checks recording permission again before starting:

```cpp
if (!canStartRecording()) {
    return;  // Permission request will trigger callback when granted
}
```

Only when `canStartRecording()` passes does the example call `StartRecording` on the Meeting SDK's recording controller, whether the new role is host or co-host.